Repeated retries that end in a failed turn, each one possibly billed, can occur in self-hosted Claude Managed Agents when replies stream through a model gateway that buffers them. The pattern shows up on long replies, once buffering holds one back for more than 5 minutes under default settings. That threshold is the value of `limits.stream_idle_timeout`.